Requiring a file path each time an agent asks to run tests is expressed in JSON Schema on Claude Managed Agents. Define `test_path` as a string property and name it under `required`, as in this Python value:

```python
{
    "type": "object",
    "properties": {
        "test_path": {"type": "string", "description": "Path to test file"}
    },
    "required": ["test_path"],
}
```

This dict becomes the `input_schema` of a custom tool, whose entry also states `"type": "custom"`, the `name` `run_tests` and the `description` "Run the test suite".